**Slow report job, immediate reply: does the runner cope?**

*My agent kicks off a report export that takes ages. I read that a Claude tool call can be answered straight away with a placeholder status, so I figured I'd plug that into the SDK tool runner like my other tools. Good plan?*

That combination won't work. What you describe is an async tool: a slow tool call that is answered right away with `status: "running"`. The tool runner, the beta SDK helper that automates calling Claude, executing tools and returning results, does not support async tools. The runner is otherwise the default for custom-tool agents on the Messages API, but this case is one of its exceptions. To use async tools for the export, write the agentic loop yourself.